A custom tool call in Claude Managed Agents can be held for approval even when the tool's permission policy is `auto`, since that policy sometimes evaluates a call to `ask`. Someone has to answer such a call, and that job stays with the application's event loop, which sends the allow or deny as a `user.tool_confirmation` event. This remains true when execution is delegated to the session tool runner in the Python, TypeScript and Go SDKs: the runner runs the calls, while the verdict on each `ask` comes from your code.